**Claude agent with search and file-read tools. What about the loop itself goes in a cost profile?**

Record two things from the loop code. One is depth: how many turns the agent runs. The other is accumulation: whether bulky tool results build up in the context across those turns.

As an example, an agent that reads a long file on an early turn and keeps that output in its history still carries it on later turns, along with every other large result collected since. Trace how your code appends tool results between Claude API calls to see whether that happens. These are structural facts that a usage report does not show, so the check is worth doing even when you have measured token totals. Loop hygiene counts among the cost levers that lower spend without lowering output quality.